**Q: I want a bare JSON array back from MCP sampling. I can pass `format` with a schema thanks to SEP-1577, can't I?**

Not on the basis of that SEP. SEP-1577 (Sampling With Tools, created 2025-09-30) only sketched `format` as an out-of-scope follow-up for simpler structured outputs. The param would go on `sampling/createMessage`, the Model Context Protocol request a server sends to get a model completion from the client:

```typescript
format: {
  type: "json_schema",
  "schema": {
    "type": "array",
    "minItems": 5,
    "maxItems": 100
  }
}
```

It would allow schema types that tool inputs don't, such as this top-level array. What the SEP enabled is the workaround of one tool with a `"required"` tool choice, where inputs must be an object with properties, so the array needs a property name. Consult the current MCP specification for later changes.